**How agents built on the Claude Agent SDK take action**

The Claude Agent SDK, which Anthropic renamed from the Claude Code SDK, is a collection of tools for building agents on top of Claude Code. Anthropic's article of September 29, 2025, "Building agents with the Claude Agent SDK," describes an agent loop of gathering context, taking action and verifying work. Two of the ways to act are writing code and calling external services.

Code generation was illustrated with a product that had recently launched at the time: file creation in Claude.AI. According to Anthropic, that feature relies entirely on generated code. Claude (the article gives no model version) writes Python scripts that produce Excel spreadsheets, PowerPoint presentations and Word documents. Anthropic said this yields consistent formatting and complex functionality "that would be difficult to achieve any other way."

External services are reached through the Model Context Protocol (MCP), which supplies standardized integrations and takes care of authentication and API calls automatically. A developer can link an agent to Slack, GitHub, Google Drive or Asana with no custom integration code and no OAuth flows to manage. In the article's hypothetical email agent, MCP servers expose tools such as `search_slack_messages`, for understanding team context, and `get_asana_tasks`, for seeing whether a customer request already has an assignee. Anthropic added that the growing ecosystem of pre-built MCP integrations lets developers add capabilities quickly and keep their attention on agent behavior.

Action is followed by the last stage of the loop, in which the agent evaluates what it did. Anthropic holds that agents able to check and improve their own output are fundamentally more reliable, since they catch mistakes before these compound, correct themselves when they drift, and improve with each iteration.